**Added entry (Update Bundle Repositories)**

An added entry, in the beta Claude Tag API for Claude Enterprise organizations, is a repository entry that a current read of the Bundle doesn't return in the same list. Narrowing `acme/*` (every repository the GitHub App reaches in `acme`) to `acme/api` adds an entry. So does sending a name that only an earlier read returned. Update Bundle Repositories requires each added entry to be in a connected GitHub organization. When the entry names a single repository, the GitHub App must also reach that repository.